The infrastructure team at a museum audio-guide startup hesitates to let an automation role call `DisableKey` on Claude Platform on AWS. They worry it would switch off an AWS KMS key that their other AWS services also depend on.

That action does not reach into KMS. The encryption key IAM actions (`RegisterKey`, `GetKey`, `ListKeys`, `UpdateKey`, `DisableKey`) manage the organization's customer-managed encryption key (CMEK) registrations, meaning the record of which KMS key ARNs are registered. None of them creates, changes or disables a key in AWS KMS itself.

`DisableKey`, which authorizes `DELETE /v1/organizations/external_keys/{id}`, only removes a registration from that record. It has a built-in check too: while any workspace still uses the key, the request is rejected. The team can remove a registration once no workspace relies on it, and the key in KMS stays as it was.